`userEmail`, `tk` and `zak` are among the optional keys of the `ZoomMtg.join()` payload in Zoom Meeting SDK Web Client View, the full-page embedded Zoom meeting. They should never be passed with `undefined` values, according to the `zoom-meeting-sdk-web-client-view` skill in the partner-built Zoom plugin. The skill's approach is to build a payload object first and attach each optional key only when its value is a non-empty string.